# Glossary: three host lists in Claude Managed Agents

Claude Managed Agents (beta) has three lists that name hosts or domains. They sit on different objects and do different jobs.

**`allowed_hosts`, on the environment.** With `limited` networking, this list names the hosts that code in the sandbox can reach, and it also bounds the `web_search` and `web_fetch` tools. With no entries, neither tool returns a page or a search result. A web tool that has no domain list of its own draws only from these hosts. Matching is strict: `example.com` means that one host and excludes `www.example.com`, while `*.example.com` means every subdomain and excludes the bare `example.com`. The list is shared, so a host added for a web tool's benefit becomes reachable by sandbox code too.

**`allowed_domains`, on a web tool.** Java and PHP spell it `allowedDomains`; C# and Go spell it `AllowedDomains`. Matching is broader: `example.com` takes in that domain and each of its subdomains, and no other domain. Anthropic recommends setting it on both web tools in every type of environment. That includes `limited` environments, where `allowed_hosts` already applies. It also includes `unrestricted` environments and self-hosted sandboxes, neither of which limits the web tools.

**`networking`, on a vault credential.** A vault stores secrets, and an environment variable credential (not available with self-hosted sandboxes) has its own host list when its `networking` is `limited`. The list says where the real secret may be used. It grants no network access: a host named here stays closed until the environment also allows it. Name exact hosts. Responses reach the sandbox unredacted, so leave out wildcards, shared-hosting domains and any host that echoes request headers.

| List | Set on | Controls |
| --- | --- | --- |
| `allowed_hosts` | Environment | Sandbox traffic and web tools |
| `allowed_domains` | Web tool | That tool's pages or results |
| `networking` | Credential | Where the secret is swapped in |